Hana wants client applications to read her workspace's team list at one address, and any single person's profile at an address containing that person's ID. In v2 of the MCP TypeScript SDK both are resources, meaning read-only data at a URI. `server.registerResource` takes a name, a URI, metadata and a handler that returns `contents`:

```typescript
server.registerResource(
  "example-teams",
  "example://teams",
  { title: "Teams", description: "Every team in the Example workspace", mimeType: "application/json" },
  async (uri, ctx) => {
    const teams = await apiRequest<unknown>("teams", {}, ctx.mcpReq.signal);
    return { contents: [{ uri: uri.href, mimeType: "application/json", text: JSON.stringify(teams) }] };
  }
);
```

`apiRequest` stands for her own upstream API helper. For profiles she passes `new ResourceTemplate("example://users/{userId}", { list: undefined })` in place of the fixed URI. The matched variables then arrive as the handler's second argument, so its signature becomes `async (uri, { userId }, ctx) => ...`.